A developer exposing a manufacturing plant's maintenance-log server to Claude has a secret from the organization's Owner and was about to paste it into a command line. He wants the file written correctly before bringing the containers up.

For a Claude Enterprise MCP tunnel on Docker Compose, that secret is the connect token, which the tunnel client presents to Anthropic. It belongs in `data/connect-token` with mode 0400, owned by UID and GID 65532. From the deployment directory, in bash or zsh, this reads it silently:

```bash
(
  sudo -v && printf 'Connect token: ' && read -rs TOKEN; echo
  [ -n "$TOKEN" ] && printf %s "$TOKEN" |
    sudo install -m 0400 -o 65532 -g 65532 /dev/stdin data/connect-token &&
    sudo ls -l data/connect-token
)
```

The listing should show the current time and a size above zero. He then starts the stack from the same directory:

```bash
docker compose up -d
```